**Q: What is Code w/ Claude? I keep seeing the name pop up.**

Code w/ Claude is Anthropic's annual developer conference. Anthropic described the San Francisco 2026 edition in a recap dated May 12, 2026. According to that recap, the event ran for two days and brought together developers, engineers, and founders. The program consisted of keynotes, breakout sessions, and workshops, and attendees took part in them with the teams building Claude. The recap was filed under two products, Claude Code and Claude Platform, and Anthropic used the conference to announce changes to both.